Only the most skilled humans still outdo frontier AI models at finding software vulnerabilities and exploiting them, according to Anthropic. The company does not expect that ability to stay confined to a few models. Its expectation is that the capability will spread across AI models in a matter of months and reach everyone, including people who would use it to attack. Both the assessment and the forecast appear at the top of Anthropic's cybersecurity solutions page on claude.com.